Ready to try new-customer sign-up, the technical lead at a wine-cellar inventory service looks under **Connectors** on the OAuth app's **Settings** tab in the Claude Console. The connector has no test button.

For sign-up from your connector (signing in with Claude is in beta), both the listing and the account have requirements. The listing must be published, be **Verified**, and have no more than one server address. Its **Authentication requirement** must be **Always required**, and the connector can't display a form in Claude before it connects.

The lead's Claude account needs two roles: Admin in the Console organization, and a role that manages the listing in the claude.ai organization that owns it. On a Team or Enterprise plan, that means an Owner or Primary owner. The claude.ai Admin role can't manage listings, and a custom role might not work.